An advisor preparing an annual review asks for a full year of custodian notices and a full year of service-request history. How far back can each go, and which end date should the request carry?

The Schwab read rules in Anthropic's Claude for Financial Advisors plugin give the limits. Alerts go back at most 18 months, so a year fits. The status feed goes back at most 90 days, so it cannot cover the full year.

Dates for both alerts and the status feed are Eastern Time. An end date later than the present moment in Eastern Time is refused. Since the end date defaults to now, the rules tell Claude to leave it out, which avoids that refusal.